The Harness Changes panel in the claude-api skill's eval report shows the rationale and diff for a non-baseline variant of a Claude app, such as `v1`. The files behind a variant's change record are `change.md`, `change.patch` and the snapshot pairs `<name>.before.<ext>` and `<name>.<ext>`. Leaving them out does not make the report builder raise an error. It still produces a report, and the panel is quietly empty.